An events company reuses the same conference deck once a year and leaves it untouched in between. Its administrator notices that the organization's Claude Enterprise plan is set to keep data for less time than that, and wonders whether the deck will survive.

It may not. A custom data retention period set on an Enterprise plan can cover artifacts, such as decks, docs, and designs, and an artifact can be permanently deleted if nobody opens it for that period. The deck's owner should open it before the period runs out.

The same applies to projects and design systems moved from standalone Claude Design. For a moved project or design system, the period starts on the day of the move and restarts when someone opens or edits the artifact.